# Code review: a gateway configuration for Claude Desktop

An administrator submitted this managed configuration for a third-party (3P) gateway deployment. Values that don't matter to the review are elided.

```text
"inferenceGatewayAuthScheme": "auto",
"inferenceGatewayHeaders": ...,
"trustBootstrapLocalExec": ...,
"enduserAttribution": ...,
"isDxtEnabled": ...,
"isDxtSignatureRequired": ...,
"toolSearchEnabled": ...
```

**Five names are outdated.** Claude Desktop v1.40609.0 (2026-08-27) deprecated them, with acceptance ending October 7, 2026, 12:00 PM Pacific Time. Past that point an old name falls back to its fail-closed value or default.

**Delete the auth scheme line.** The value `auto` was deprecated with the same cut-off, and `bearer` is the default. Had the value been `sso`, the replacement would be `inferenceCredentialKind: "interactive"`.

**Write headers as a JSON object.** Header maps given as strings or lists were deprecated in `inferenceCustomHeaders`, `otlpHeaders`, `otlpResourceAttributes` and `bootstrapHeaders`.

**Search the rest of the file for `ask-session`.** That tool-permission value was deprecated in favor of `ask` in `builtinToolPolicy`, `managedMcpServers[].toolPolicy` and `orgPluginSettings[].tools[].permission`.

**Keep `toolSearchEnabled`, but expect only tool search.** The same release changed it on gateway deployments to enable tool search alone, leaving other experimental Claude Code betas suppressed.

The revised version:

```text
"inferenceCustomHeaders": { ... },
"trustBootstrapDelivery": ...,
"endUserAttribution": ...,
"isDesktopExtensionEnabled": ...,
"isDesktopExtensionSignatureRequired": ...,
"toolSearchEnabled": ...
```

The attribution rename is easy to miss, because `enduserAttribution` and `endUserAttribution` differ by one capital letter.